**Q: Hi! I just finished the Rust weather server from the MCP server quickstart, and now I've written the Rust client from the "Build an MCP client" tutorial too. How do I get the two talking to each other?**

Build the weather server first, because the client launches the compiled binary. Then pass the binary's path to the client after `cargo run --`, with a command similar to this one:

```bash
cargo run -- ../weather-server-rust/target/debug/weather
```

Adjust the path if your weather server project lives somewhere else. The Model Context Protocol (MCP) client treats the arguments after `--` as the command that starts the server, and a compiled executable needs no runtime in front of it. Once connected, the client lists the weather server's tools, `get_alerts` and `get_forecast`.